# How to go from no account to a list of Agent Skills on macOS (Python SDK)

Agent Skills add specialized expertise to Claude. These steps prepare a Mac for using them through the Claude API and end with a first Skills API call.

**1. Gather the prerequisites.** You need a client SDK for your language (Python here), or `curl` and `jq` if you prefer raw requests. Some familiarity with making API requests is assumed. You also need a Claude Console account, which you can create at platform.claude.com, and a way to authenticate.

**2. Install `ant`, Anthropic's CLI.** Signing in with it is the recommended authentication route for local development. With Homebrew on macOS:

```bash
brew install anthropics/tap/ant
```

The curl installer is an alternative that works on macOS, Linux, and WSL:

```bash
curl -fsSL https://platform.claude.com/install/ant.sh | sh
```

**3. Sign in.**

```bash
ant auth login
```

A browser opens. On your first sign-in, pick an organization if you are a member of several, then pick a workspace.

**4. List the Skills that Anthropic manages.** With `client` already set up as your Python SDK client, run:

```python
skills = client.skills.list(source="anthropic")

for skill in skills.data:
    print(f"{skill.id}: {skill.display_name}")
```

The output has four entries, with the IDs `pptx`, `xlsx`, `docx`, and `pdf`. These are the PowerPoint, Excel, Word, and PDF Skills.